To keep unit tests offline, a developer at a moving-company quote service is writing an in-memory fake of the Python client. Her first draft gives every fake resource both a `delete` and an `archive` method, which would let tests pass on calls that the real SDK lacks.

Claude Managed Agents (beta) resources differ in how they are removed, and the fake should mirror that:

| Removal methods | Resources |
| --- | --- |
| `archive` only | Agents, Session Threads |
| `delete` only | Session Resources, Files, Skills, Memories |
| `delete` and `archive` | Environments, Sessions, Vaults, Credentials, Memory Stores |
| neither, only `redact` | Memory Versions |

So `client.beta.agents.archive` exists with no `delete` beside it, while `client.beta.sessions` has both. The fake also needs no way to restore an agent. Archiving an agent is permanent, there is no unarchive, and new sessions cannot reference the archived agent.